# Study Notes: Spreading Credit Across Touchpoints

The performance-report skill in Anthropic's marketing plugin (GitHub repository anthropics/knowledge-work-plugins) describes attribution as determining "which marketing touchpoints get credit for a conversion." The topic matters because a buyer typically deals with multiple channels before converting. Of the skill's six common models, last touch and first touch give everything to one interaction. Linear, time decay, position-based (U-shaped) and data-driven divide the credit. These notes review three of the dividing models.

| Model | Credit rule | Best for | Limitation |
|---|---|---|---|
| Linear | Equal credit to all touchpoints | Fair representation of all channels | Does not reflect relative impact |
| Time decay | More credit to touchpoints closer to conversion | Balanced view favoring recent interactions | May undervalue awareness |
| Data-driven | Algorithmic credit based on conversion patterns | Most accurate representation | Requires significant data volume |

The data-driven limitation is a real condition. The skill states that the model needs high conversion volume to be statistically meaningful.

The skill holds that multi-touch attribution is better than single-touch, but it still recommends last touch as the starting point for a team with no model, because it is the simplest and most actionable and any model is better than none. Single-touch models also have a use as a pair: comparing first touch and last touch shows which channels drive awareness and which drive conversion. Whichever model is chosen, the skill warns that none is perfect and that attribution should be read directionally rather than as absolute truth.